Wiring an automation, defining segment conditions, and designing an email are complex jobs in Customer.io, and Claude receives guidance for them that is scoped to the plan of the user's account. That guidance comes from schema lookup through `cio_schema` and from skills that are kept current on the server, which Claude reaches with `cio_skills_list` and `cio_skills_read`. All three tools belong to the Customer.io connector for Claude.